A translator followed IT's request and signed in to Claude Desktop again, this time choosing the agency's Claude Console organization rather than her old one. Her earlier sessions no longer show in the app, and she fears that months of work were erased.

They weren't deleted. Unless the configuration key `deploymentOrganizationUuid` is set, Claude Desktop stores sessions and other local data under the organization of the sign-in. After a sign-in to another organization, earlier data can stop appearing in the app.

Her administrator might think of setting `deploymentOrganizationUuid` now, before the rest of the staff switch over. Setting the key at this point has the same effect: earlier data can stop appearing. Neither the new sign-in nor the new key deletes the earlier sessions. The administrator can warn the others about this before asking them to sign in with a different Claude Console organization.